The Anthropic Software Directory Terms include a compliance warranty. Whoever submits Software, meaning an MCP server, Skill folder, plugin, app, or other software, container, or data, to an Anthropic directory warrants that both the Software and its ordinary, intended use comply with all applicable laws and regulations. The submitter also warrants that neither violates Anthropic's Software Directory Policy, which is a separate document that may be updated from time to time.